A developer whose application calls Sonnet 4.6 through the API might wonder whether it disappeared when it left the Claude apps for some plans in December 2026. It did not. Anthropic's removal of Claude Sonnet 4.6 concerned the model selector in Claude and the model list in Claude Code on certain plans, and Claude Platform (API) was listed among the places the change left untouched, so the model is still available there.